Lena leads a data team and opens a pull request that lowers the required approvers from two to one. She expects that pull request to need only one person, yet it still asks for two.

Claude Approvals evaluates a pull request that changes a policy file, such as `.claude/approvals.yml`, with the rules on the default branch. Lena's edit has to meet the current rules before her new ones exist there.

After the merge, new pull requests get the new rules. Pull requests that are already open get them from their next evaluation. Approvals can read the earlier copy for a few minutes more, so a result right after the merge may still reflect the old rules. A comment of `@claude approvals rerun` evaluates an open pull request immediately.